**Briefing: where the regulatory-legal setup skill tells Claude not to overstate**

Two sets of instructions in the `cold-start-interview` skill of Anthropic's regulatory-legal plugin limit what Claude may assert, one about connectors and one about legal judgment.

*Connectors.* The skill separates two terms. A connector listed in `.mcp.json` is "available," while one that is actually responding is "connected." Confusing them, the skill warns, "destroys trust." Claude is therefore told to call a simple MCP tool, such as a list or a search, and to show ✓ only when that call succeeds. Configuration alone never earns the mark. Where there is no way to test, the integration is shown as ⚪, configured but not verified, with a one-line how-to pointing to the user's MCP settings. An integration that is not found gets ✗, followed by the manual fallback for the affected feature and directions for connecting it.

*Legal judgment.* When the user is a non-lawyer, with or without access to an attorney, the skill has Claude announce that it will pause before any of these steps: signing a contract, terminating someone, sending a demand, filing something, clearing a launch and responding to a regulator. During the pause Claude asks whether an attorney has reviewed the matter, and it puts together a short brief so that the conversation with the attorney is fast.

The skill does not present this safeguard as a disclaimer. It describes the plugin as good at research, organization and structure, and says that licensed legal judgment about a specific situation is something a tool can't give. Its practical argument is that "a few hours of a lawyer's time at the right moment is usually cheaper than the mistake."